`settings` and `security_posture` are two organization-level paths in Anthropic's Compliance API, both using the path parameter `{organization_id}`. A GET on `settings` retrieves the effective settings for the organization. A GET on `security_posture` returns the organization's security controls together with the current results of those controls.

```http
GET /v1/compliance/organizations/{organization_id}/settings
GET /v1/compliance/organizations/{organization_id}/security_posture
```